**Decision guide: matching a payroll task to the Zoho Payroll connector**

The Zoho Payroll MCP connector is an entry on Claude's marketplace that can be added to Claude. Its listing says that it lets AI assistants manage payroll processing and employee compensation through natural language. Three checks show whether a task matches what the listing claims.

1. **Check the subject of the task.** Payroll operations, payroll processing and employee compensation are the areas that the listing names. A task in one of these areas matches the connector's stated purpose.

2. **Check whether the task depends on permissions.** Automating a payroll workflow is something the listing says the connector can do only with the required permissions. The same condition covers monitoring payment status and monitoring compliance status. Someone who wants an assistant to watch payment status, for example, is relying on a capability that the listing ties to those permissions.

3. **Check the tool names.** The connector lists four tools: `ZohoMCP_executeTool`, `ZohoMCP_getFeatures`, `ZohoMCP_getSchema` and `ZohoMCP_listTools`. None of the names refers to workflows, payments or compliance, so the listing's written description is the place where those abilities are stated.

When a task passes these checks, the connector's page is claude.com/marketplace/plugins/zohopayroll, and its "Add to Claude" link opens in a new tab.